**I'm new to testing AI agents. What do Anthropic's engineers actually measure an agent against?**

They measure it against a golden dataset. Anthropic's forward deployed engineering (FDE) team describes this in step 07, "Create the evals," of its agent-building playbook, "How Anthropic's engineers turn ideas into AI agents," which Abby Sticha published on December 7, 2026. A golden dataset is a set of real cases. Each case has two parts: the inputs the agent sees and the outputs the work should produce. Step 07 belongs to Phase 3 of the playbook's five phases, and it follows step 06, in which the team builds the agent prototype.